**Questions and answers on the Kolena connector**

*What is Kolena, and where is it listed?*
Kolena appears in the Claude marketplace at claude.com/marketplace/plugins/kolena-connector. With it, a team can convert the document review it keeps repeating into a Kolena Agent without leaving Claude. Its tagline reads "Codify document workflows. Run them on everything. Act on what they find".

*Which tools deal with prompts?*
Four tools do: `kolena_create_prompt`, `kolena_update_prompt`, `kolena_delete_prompt` and `kolena_run_prompts`.

*Does the connector have any delete tools?*
It has exactly one, `kolena_delete_prompt`. No other tool in the connector has delete in its name.

*How are documents and runs handled?*
Five tools cover them. The upload tool is `kolena_create_upload_target`. Runs are served by `kolena_list_runs` and `kolena_get_run`, their results by `kolena_list_run_results`, and their documents by `kolena_download_run_documents`.

*Are there tools for accounts, billing and usage?*
Yes, there are four. Accounts and workspaces each have a list tool, `kolena_list_accounts` and `kolena_list_workspaces`. Billing is covered by `kolena_get_billing_summary`, and usage by `kolena_list_usage_records`.

*Is `kolena_run_prompts` the same as the tools for runs?*
It is a separate tool. In `kolena_run_prompts`, "run" is the verb and prompts are the object, which places it with the prompt tools. In `kolena_get_run` and `kolena_list_runs`, a run is the thing being fetched or listed.